CLAUDE.md is a markdown file that holds project-specific instructions, conventions, and context for Claude Code. Its contents are the things that Claude should know in every session. Some repositories already contain an AGENTS.md file written for other coding agents, and in that case Claude Code can read AGENTS.md in place of a CLAUDE.md.